Sorting a flood of incoming tickets into categories, sending each query to the right handler, pulling fields out of text, and serving as a subagent in a larger system all share two traits: volume is high and delays are costly. Classification, routing, extraction, and subagent tasks of this kind are what one Claude Platform model was built to handle, and that model is Claude Haiku 5.5.